**What the Claude Team plan contains**

The Team plan is a paid tier of the Claude chat experience intended for teams. Its availability is currently limited to certain supported locations. Its contents are easiest to understand as a base inherited from the Pro plan with further capabilities added, and Standard seats include all of the items described here.

The inherited base is the whole of Pro. Members can use all available models and work in projects, knowledge bases and collaboration features. They get Cowork, and they get Claude Code, which takes on coding tasks from concept to completion directly from the terminal. A 200k context window leaves room for long documents and multi-step conversations. Priority access in high-traffic periods and early access to new features carry over as well.

Two further inclusions concern an organization's existing knowledge. The first is connectors, which link Claude to workplace tools: Google Drive, Gmail, Google Calendar, GitHub, Microsoft 365 and Slack. Once a tool is connected, Claude can search it and pull in context from documents, emails, calendars and team communications, with no manual uploading.

The second is enterprise search, a dedicated search project that gives unified access to knowledge. It arrives pre-configured with optimized search instructions and is provisioned automatically for every member of the organization. Its searches cover Slack, Microsoft 365 and custom connectors.

Finally, the plan extends beyond chat to the Claude API. Team includes monthly credits for the API, a benefit it shares with the Claude Max and Ultra plans.